Three teams share the repository of a translation service for restaurant menus, and nobody knows every place that calls the Claude API. After moving from 0.x to 1.x of the `anthropic` Python SDK, the lead plans a meeting where each team reads the others' files line by line to find leftovers.

The project already has `mypy` configured, and running it with 1.x installed covers most of that ground. The 1.x release removed long-deprecated surface, including renamed types and dropped arguments, and nearly every call site that the manual edits missed shows up as a type error. `pyright` output serves the same purpose.

"Nearly every" is not "all". The type checker run accompanies the other checks: repeating the searches for old 0.x patterns, passing `python -m compileall -q <scope>`, and running the test suite if it works without credentials.